**MCP can deprecate a feature because almost nobody uses it. Who measures that? Is there usage data somewhere?**

When SEP-2596 was written, there wasn't. The Model Context Protocol's Specification Feature Lifecycle and Deprecation Policy (created 2026-04-17) allows a feature to be deprecated on "negligible adoption" grounds, yet the project had no shared telemetry to measure adoption. The SEP therefore relies on attestation from SDK maintainers for this criterion until a telemetry source exists. Where such telemetry should come from was recorded as one of the SEP's open questions and was not answered in it. Because SEP-2596 is Final and does not reflect later changes, look to the current specification and its changelog for authoritative requirements.